**`plugin_name` in Get Plugin Usage: reading `third-party`**

`plugin_name` is a field of Get Plugin Usage in the Claude Enterprise Analytics API. Following the session change of November 20, 2026, its value `third-party` could represent plugins that Anthropic did not make, including ones an organization built for itself. The cause was missing information: for chats that the change had reached, the API did not get the names of some of these plugins.